# Risk register: video-rendering agent with async tools

The agent uses the Claude Messages API with an async render tool, a server tool, and message threads. A running result reports a render in progress, and a late result delivers an earlier call's outcome in a later message.

| # | Risk | Cause | Response |
| --- | --- | --- | --- |
| 1 | Long renders return 404 | Threads are short-lived, and a call that runs for minutes can outlive one. | If most late results would miss the thread, omit `thread`. |
| 2 | Compaction during a render | A call is still running at a `compaction` block. | Send the conversation without `thread`. Expect `thread_not_found` for a late result on a thread that starts at such a block. |
| 3 | Result sent beside unfinished server work | A running or late result follows a response with an unfinished server tool call, MCP connector call, or run of Claude's code. | Expect `thread_not_found` and replay. |
| 4 | Result sent after the turn ended | The thread's `tools` includes a server tool, so a late result is expected to get the 404. | Replay. |
| 5 | Unpredicted 404 | Some threads reject all late results, and only the error reveals it. A just-used thread can fail too. | Handle the error on every late-result send. |
| 6 | Backup model lacks support | Our code falls back to another model on the client side. | For requests with the wait tool, a running result, or a late result, choose a model that supports async tools. |

"Replay" means sending a new create request, the request that starts a thread, built from the application's own copy of the conversation and including the result. Risks 3 to 5 therefore require storing that copy.